**Own-server-certificate option for Claude Enterprise MCP tunnels**

The own-server-certificate option means that you, and not the tunnel's setup component, supply the server certificate for a Claude Enterprise MCP tunnel install. Under this option, setup doesn't run when you deploy a corrected tunnel domain or ID. Every install made with `kubectl apply` uses the option, so its corrections always follow the steps for your own server certificate. On a research preview tunnel, the correction steps hold from release 3.0.0 onward.